To choose among frontier models for agentic video editing, one team assembled over 100 test cases from real user queries, favoring edits that were nuanced and hard. A language model grades every test, an approach called LLM-as-judge, and that grader has been calibrated against human reviewers. The framework is built around "Don't break things," "Do what I asked," and "Do it well." It is the internal framework that Descript used when evaluating models for its Underlord agent.